# Briefing: What the Claude for Teachers Lesson Planner Settles Before Drafting a Math Lesson

Anthropic's GitHub repository anthropics/k12-teacher-skills holds the four agent skills included with Claude for Teachers. One of them, `k12-lesson-plan-creation`, builds classroom-ready, standards-aligned lesson plans. When the subject is math, it loads `references/math.md`, titled "Math — lesson pedagogy". That file has Claude assess two things before asking the teacher anything.

**State.** Claude is told to scan the conversation for a state name, a phrase such as "I teach in [state]", or state-specific codes such as TEKS, SOL, OAS or CA-CCSS. A detected state is stored, passed as the jurisdiction in the Knowledge Graph (KG) standard lookup, and used to update the default standards framework.

**Curriculum.** Claude looks for signs of Illustrative Mathematics (IM) anywhere in the conversation, not only in the latest prompt. An explicit name, IM terminology, or context that makes IM use probable marks the lesson "IM-confirmed". With no such signs it is "not IM-confirmed".

**Questions.** If key information is still missing, Claude asks in a fixed priority: grade level, then topic, then curriculum if it cannot be inferred, then state if it cannot be inferred. Everything else is inferred. Three defaults apply silently: a 45–60 minute lesson, universal access design, and the Common Core State Standards (CCSS), which a detected state's framework replaces.

**Standards.** Grounding follows "Step 2 — Ground in standards" in SKILL.md. When the Learning Commons Knowledge Graph is connected, Claude is directed to the Mathematics section of `references/learning-commons-kg.md`. When it is not, Claude works from best knowledge and adds the disclaimer footer.